The founder of a boat-charter booking assistant estimates monthly spend by multiplying all tokens by one blended number, and the estimate never matches the bill. The assistant runs on Claude Fable 5.2 with prompt caching, and that model prices five kinds of token separately.

| Token type | Price per million tokens |
| :-- | :-- |
| Input | $8 |
| Output | $40 |
| 5-minute cache write | $10 |
| 1-hour cache write | $16 |
| Cache read | $0.20 |

Suppose a month has 2 million input tokens, half a million output tokens, 1 million tokens of 1-hour cache writes, and 10 million tokens of cache reads. The lines come to $16, $20, $16, and $2, for a total of $54. These rates are specific to Claude Fable 5.2; the cache read price in particular differs by model.